The Recording Flow in the Zoom plugin's Recording & Transcription guide describes the webhook-and-API pipeline for Zoom cloud recordings in five steps. First, the meeting ends. Second, the cloud recording processes. Third, the `recording.completed` webhook fires. Fourth, the app downloads the recording files through the API. Fifth, the app gets the transcript through the API, a step that applies only if transcripts are enabled. The Zoom plugin is a partner-built Claude plugin in Anthropic's `knowledge-work-plugins` repository.